**Latency optimization rules take precedence over loop defaults**

The latency optimization rules govern an eval hill-climb on a Claude-powered app whenever cutting latency is the goal, and they win where they differ from the loop's own. The loop normally asks that quality stay "within noise of baseline". Under the latency rules, quality must instead meet the bar the user set for the latency work; these two standards match only if the user gave no bar. The tasks that the latency work sets aside and its final re-run also apply.